# Worked Example: Sizing a Three-Column Table with `docx`

Suppose a Word document on Letter-size paper with 1-inch margins needs a table of three equal columns, built with the `docx` JavaScript library. The steps follow `docx-js.md`, the docx skill tutorial in the resume-generator demo of Anthropic's `anthropics/claude-agent-sdk-demos` repository.

**Find the available width.** Table widths are expressed in DXA, a unit equal to a twentieth of a point, and 1440 DXA make 1 inch. A Letter page with 1-inch margins leaves 9360 DXA of usable width.

**Divide it.** Three equal columns take 3120 DXA each, which matches the tutorial's precomputed `columnWidths: [3120, 3120, 3120]`. For two equal columns, the precomputed value is `columnWidths: [4680, 4680]`.

**Write the width twice.** The tutorial asks for both a `columnWidths` array on the `Table` and `width: { size: X, type: WidthType.DXA }` on each `TableCell`.

```javascript
const cell = (label) => new TableCell({
  width: { size: 3120, type: WidthType.DXA },
  verticalAlign: VerticalAlign.CENTER,
  children: [new Paragraph({ children: [new TextRun(label)] })]
});

new Table({
  columnWidths: [3120, 3120, 3120],
  margins: { top: 100, bottom: 100, left: 180, right: 180 },
  rows: [
    new TableRow({
      tableHeader: true,
      children: [cell("Role"), cell("Company"), cell("Years")]
    })
  ]
})
```

**Set the remaining properties at the right level.** Cell margins, unlike widths, need no repetition: `margins` on the `Table` covers all cells, and the numbers used here are those of the tutorial's own example. `tableHeader: true` on the `TableRow` marks that row as the header, while `verticalAlign: VerticalAlign.CENTER` belongs to the cell and centers its content vertically.